**Tiny driver here, three members only. I'm about to wrap it as `TracedBrowser(MyBrowser)` with an `execute` override. Any trap?**

There is one. In the beta browser toolset of Anthropic's Python and TypeScript SDKs, a member (browser action) that your class doesn't implement is normally sent to the API as disabled. An `execute` override ends that: the SDK counts every member as implemented, and Claude is offered every member that's on by default, including those your three-member driver can't serve.

Before you use the subclass, disable each unserved member in `configs`. Supposing `find` and `zoom` are among them:

```python
browser = TracedBrowser(
    backend,
    configs={"find": {"enabled": False}, "zoom": {"enabled": False}},  # plus the rest
)
```